**Q: So if I handle `sandbox_egress_restricted`, I've covered every way the spend limit approval call can fail, right?**

No. `sandbox_egress_restricted` (HTTP status 403) is the only error code specific to the Claude API's Approve Spend Limit Increase Request endpoint, but it is not the only error you can receive. Any method in the Claude API can also return the general HTTP errors, and POST `/v1/organizations/spend_limit_increase_requests/{spend_limit_increase_request_id}/approve` is no exception.

A complete handler therefore has two parts. One branch checks `error.details.error_code` in the response body for `sandbox_egress_restricted`. A second branch catches the general HTTP errors, so that those failures are not missed or mistaken for a successful approval, which returns HTTP 200.